`delete:compliance_user_data` is the only one of the four Compliance Access Key scopes that removes data. A key holding it can use Claude's Compliance API to delete user chats, files, projects, and code artifacts, and the deletion is permanent. A primary owner or organization owner of a Claude Enterprise organization selects the scope when creating the key in claude.ai.